Revising the system prompt of an existing Claude Managed Agents agent does not call for creating another agent. The application sends the agent's ID, its version and the new prompt, then reads the new version number from the object that comes back. Agent objects are immutable per version, so the change lands in a new one. The Ruby SDK method for this is `client.beta.agents.update`, found in the beta namespace.

```ruby
updated_agent = client.beta.agents.update(
  agent.id,
  version: agent.version,
  system_: "You are a helpful coding agent. Always write tests."
)
new_version = updated_agent.version
```